The web search settings on the Capabilities page of the Claude Console apply to Claude Managed Agents sessions. Sessions have followed the **Allow web search** setting since October 6, 2026, and the web search domain restrictions since October 14, 2026. An agent receives only the search results permitted by both the organization's domain restrictions and the `allowed_domains` or `blocked_domains` list on its `web_search` tool.